**Looking up a single role by ID in a Claude Enterprise organization**

When a Claude Enterprise organization has the ID of an RBAC Role and wants that role's record, it sends a GET request to `/v1/organizations/rbac_roles/{rbac_role_id}` on the Claude API, with the ID in place of `{rbac_role_id}`. RBAC stands for role-based access control. This operation is called Get RBAC Role. It is one part of the RBAC Roles API, and that API is not offered to organizations other than Claude Enterprise ones.